A data engineer named Tobias had a plan to stack behavior. One marketplace ships a `sql-guard` plugin whose hooks live in `hooks/hooks.json`, another marketplace ships its own `sql-guard` with different hooks in the same file, and he wanted both sets active at once. He enabled both in Claude Code and expected them to merge.

Claude Code doesn't combine them. For each manifest name, meaning the `name` value in a plugin's manifest, a single plugin registers the hooks in its `hooks/hooks.json`. The same limit covers the other form of plugin hooks, the hooks module: one plugin per name loads one. With two same-named copies enabled, Tobias gets the hooks of the copy that holds the name, and the other copy's hooks are left out even though `/plugin` shows both as enabled. He has to pick which `sql-guard` he wants and disable or uninstall the other.